The Excel financial model built in Task 2 of the initiating-coverage skill, from Anthropic's financial-services repository, has six essential tabs: Revenue Model, Income Statement, Cash Flow Statement, Balance Sheet, Scenarios and DCF Inputs. The Scenarios tab is a Bull/Base/Bear comparison table, and the skill requires all three scenarios to be completed with different parameters. The DCF Inputs tab, where DCF stands for discounted cash flow, is prepared for the valuation performed in Task 3.